**Q: I always run a final confirmation at the end of a Claude cost search. Won't that catch any configuration that passed by luck?**

It will, but too late. When you walk Claude model tiers and effort levels, a passing cell becomes the incumbent and its cost c* prunes the rest of the search. A lucky pass can therefore prune the true winner, and the confirmation exposes the mistake only once those cells are gone. Seeing a lower tier fail doesn't help either, since that tells you nothing about whether the pass above it was real.

This makes the false pass the expensive error. In one measured case, a winner scored 11 of 20 on a single repeat and later drew 6 of 20 with an identical configuration. Rerun passes that land inside the noise bar before promoting them.